**Permission prompts and worktree removal in the Claude Code VS Code extension**

Permission prompts in the Claude Code extension for VS Code gained a warning in version 2.1.336, released on December 3, 2026. When a git worktree removal would discard work, the prompt was changed to say so before the removal went ahead. This improvement was listed for the VS Code extension specifically.